**Mouse support in the Claude Code `/config` panel**

`/config` gained mouse support in fullscreen mode with Claude Code 2.1.271, released September 14, 2026.

```
/config
```

In that panel, the mouse wheel scrolled the settings list, clicking a setting's value changed it, and the row beneath the pointer was highlighted.